At a telecom provider, a systems administrator has a fix ready for a production server, but the approval board will not clear it for two weeks. She wonders whether the caution is making things safer. Anthropic's post "Preparing your security program for AI-accelerated offense" says a two-week change-approval cycle for production patches is itself a security risk, in a setting where exploits can appear within hours of a patch. It applies the same judgement to emergency containment actions, such as taking a service offline, rotating a credential or blocking a network path. The remedy it recommends is to establish emergency change procedures in advance. The organization decides beforehand who can authorize these actions and how fast, so that the administrator already knows whom to ask when an urgent patch or containment step comes up.